**Is changing who can use a plugin a "write"? And downloading a version's files?**

In the Plugins API for Claude Enterprise, setting or removing an installation setting (the setting that controls who can use a plugin) is a write. The other writes are creating a plugin, creating a version, changing the served version, deleting, and updating a marketplace. Together they share the organization's limit of 60 requests per minute.

Downloading files uses `GET /v1/organizations/plugins/{plugin_id}/versions/{version}/content`, and every `GET` endpoint is a read under the 300-per-minute limit. Marketplace validation is also classed as a read, although it has an additional limit of 10 requests per minute.